**I assumed I'd set features, connectors and models on each device. What does Claude Desktop pull from Claude for Government on its own?**

Those settings come down per user, and you manage them in the Claude for Government portal instead of on each machine. The configuration Claude Desktop downloads for a user includes which products are available; tools, connectors, and plugins; limits on network and folder access; a banner message; and settings for telemetry, updates, and restarts. Model choice has its own origin: the models a person can pick are determined by that user's seat tier.